# Trademark-Only Versus Patent-Only: How the ip-legal Interview Differs

The cold-start-interview skill onboards users of the ip-legal plugin in Anthropic's claude-for-legal repository. Early on it asks a select-all-that-apply question covering six subject matters: patents (prosecution, litigation, licensing), trademarks (clearance, prosecution, enforcement, brand protection), copyright (clearance, licensing, DMCA, enforcement), trade secrets (protection programs, misappropriation, employee exit), open source (compliance, licensing, policy) and design (design patents, trade dress). Two practices that each pick a single area end up with quite different interviews.

| Interview step | Trademark-only practice | Patent-only practice |
|---|---|---|
| Part 1, practice-area mix | Pre-filled; volume follow-up for trademarks only | Pre-filled; volume follow-up for patents only |
| Part 2, jurisdiction footprint | Patents question skipped | Marks question skipped |
| Part 3, practice documents | Only documents relevant to trademarks | Only documents relevant to patents |
| Part 5, escalation | Clearance findings | FTO (freedom-to-operate) findings |
| Part 6, brand protection | Stays in the interview | Skipped |
| "Patent filing strategy" profile field (invention intake, if added) | Skipped | Stays in the profile |

The same rules extend to mixed practices. In Part 3, Claude is instructed not to request a brand-guidelines document from a practice that works in patents and open source. In Part 5, escalation questions follow the finding types that the user's areas produce: clearance only when trademark is in the mix, FTO only when patents are, and OSS (open source software) findings only when open source is. Neither single-area practice in the table would therefore be asked how to escalate an open source finding.